**Reading a background session's transcript, I saw an edit to a file in my main checkout get refused. Is that a bug?**

It is expected in a session that Claude isolates. Claude Code background sessions start in your working directory and normally move into an isolated git worktree under `.claude/worktrees/` before editing. Until Claude makes that move, three tools refuse main checkout paths under the current directory: `Edit`, `Write`, and `NotebookEdit`. Once the session is in its worktree, it writes there.

The refusal applies only to sessions that Claude isolates. A session where isolation is skipped, such as an open session you backgrounded with `←` or `/background`, or one in a project with `worktree.bgIsolation` set to `"none"`, edits without moving into a new worktree.